**Knowing who is speaking and who reacted in a Zoom app**

When a participant sends a reaction, a Zoom Apps SDK app can receive a `participantId` together with the `reaction`; the event for this is `onReaction`. Following the floor as it passes to a new active speaker is a separate subscription, one that delivers `participantId` and `screenName` and goes by the name `onActiveSpeakerChange`.

```javascript
zoomSdk.addEventListener('onReaction', (event) => {
  const { participantId, reaction } = event;
});

zoomSdk.addEventListener('onActiveSpeakerChange', (event) => {
  const { participantId, screenName } = event;
});
```